The integration flow in the Zoom plugin's "Meeting Details with Event Subscription" guide (anthropics/knowledge-work-plugins, partner-built) is split into two phases. The setup phase happens one time and consists of configuring event subscriptions. The runtime phase has two steps. The app calls the Zoom REST endpoint below and stores the meeting info, namely the topic, host, settings and `join_url`. After that it receives meeting events by webhook.

```
GET /meetings/{meetingId}
```